**Two small Claude Desktop questions: can I make a project straight from the "Add to project" menu, and can I leave voice mode from the keyboard?**

Yes to both, as of Claude Desktop v1.26832.0, released on 2026-08-06. That version added a "Start a new project" option to the "Add to project" menu. Choosing it opens the create-project dialog, so the project you want doesn't have to exist beforehand. The same release added Esc as a way to end voice mode in the chat composer: press it while voice mode is running, and voice mode stops. On versions older than v1.26832.0, update the app to get these two additions.